The deprecated extended thinking mode and the beta header `interleaved-thinking-2025-05-14` work as a pair on Claude Haiku 4.5 and Claude Opus 4.5. With both in place on a Messages API request, these two models can use interleaved thinking, in which Claude reasons about what a tool returned before making its next call or answering. Either one alone is insufficient for these models, and the feature has Beta status on them.